The maintainer of a Ruby script that summarizes podcast transcripts has pasted a secret key straight into the file, and now wants to share the script with a co-host without sharing that key.

With the Anthropic Ruby SDK, the key for the Claude API can live in an environment variable. A client is created with `Anthropic::Client.new`, and the explicit form reads the key from `ANTHROPIC_API_KEY`:

```ruby
anthropic = Anthropic::Client.new(
  api_key: ENV["ANTHROPIC_API_KEY"]
)
```

Reading from that variable is also the SDK's default, so the `api_key` argument can be left out entirely:

```ruby
anthropic = Anthropic::Client.new
```

Both forms take the key from the same place. The maintainer removes the pasted key from the script, and each person who runs it sets `ANTHROPIC_API_KEY` in their own environment.